Giving Claude a few ready-made, correct inputs for a tool is possible but never mandatory in the Claude API. The samples are written as an array of objects, and each one must conform to the JSON Schema in the tool's `input_schema`. Any tool a developer defines can carry them, whereas support among Anthropic-schema client tools (those declared with a date-versioned `type`) is partial. The tool definition field that holds this array is `input_examples`.